**How tools get registered in the Spring AI Java MCP server**

Two automatic registrations take place in the Spring AI Java weather server for the Model Context Protocol (MCP). The tools, which are methods marked with `@Tool`, reach the MCP server through auto-configuration. The class containing those methods enters the Spring application context because of an annotation on its declaration:

```java
@Service
public class WeatherService {
    // @Tool methods: getWeatherForecastByLocation, getAlerts
}
```

That class-level annotation is `@Service`, and the class it marks is `WeatherService`.